# Worked example: updating 12 tablets from the Claude app

A company's remote MCP server has a tool, `install_on_tablets`, that puts a new software version on the 12 tablets outside its meeting rooms. One tablet takes about a minute, so the full job takes about 12. Staff want to run it from the Claude app on desktop, where a tool call to a remote server is limited to four minutes in total, as it is on the web.

**Size each call.** Three tablets take about three minutes, which lets the tool return ahead of the limit with the job unfinished. Twelve tablets then need four calls.

**Write the tool.** This version uses the MCP Python SDK, and `has_version` and `install` are the company's own functions.

```python
@mcp.tool()
async def install_on_tablets(version: str) -> str:
    """Install a software version on up to three remaining tablets."""
    remaining = [t for t in range(1, 13) if not await has_version(version, t)]
    for tablet in remaining[:3]:
        await install(version, tablet)
    left = len(remaining[3:])
    if left:
        return (f"{12 - left} of 12 tablets have the new version. "
                "Call this tool again to continue.")
    return "All 12 tablets have the new version."
```

**Follow the calls.** The first call handles tablets 1 to 3 and returns "3 of 12 tablets have the new version. Call this tool again to continue." That message tells Claude how much is outstanding and how to proceed. When Claude calls again, the `has_version` check filters out the finished tablets, so the tool resumes at tablet 4 instead of repeating installations. The third call covers tablets 7 to 9, and the fourth finishes 10 to 12 and reports that every tablet is current.